At 3 a.m., Hannah watches a bad deploy spread and asks whether Claude could be permitted to roll it back by itself next time.

Anthropic's On-Call Kit (anthropics/oncall-kit) does no auto-mitigation. Its agent is read-only toward every system it monitors, and there is no allowlist to widen. The only outputs are messages, log entries, the opt-in weather report page, proposed PRs and pages.

Proposing is fully in scope. A diagnosis may end with a paste-ready flag-ramp plan or an opened revert PR, but executing either is a human act. Once Hannah acts, verification is Claude's job again: it watches the metric land back at baseline at each ramp step. If her team wants automated mitigation, it must be built outside the kit as its own system, with its own review and its own named owner.